# Troubleshooting: Which Stage Should My Warmup Run Resemble?

**Situation.** You are working in the `00-warmup` breakout of Anthropic's `agent-sdk-workshop` repository (Claude Agent SDK, Python), and you are unsure which stage of the workshop's guided demo a run is supposed to match. The warmup uses the guided demo's company-briefing agent, so its runs can be compared with that demo's Stages 1, 2 and 3.

**Check two lists.** `TOOL_CATEGORIES` holds the tool categories given to the agent, and `SUBAGENTS` holds its sub-agents. Their contents tell you what to expect:

| State of the config | Guided demo stage to expect |
|---|---|
| Unchanged starting config, with tools, subagents and memory all on | Stage 3 |
| `"memory"` removed from `TOOL_CATEGORIES` | Stage 2 |
| `"memory"` removed, and then `SUBAGENTS` emptied | Stage 1 |

**"My first run looks like the last of the three stages."** That is intended. Nothing is switched off at the start, so Stage 3 is the right comparison.

**"I edited a list and have nothing new to compare."** Each edit is followed by a re-run, and the Stage 2 or Stage 1 behavior is something to look for in that new run.

**"I cannot find the three booleans."** They belong to the guided demo, where `build_options()` checks them and sets SDK options directly. Breakouts use `_build_options()` instead, which reads your lists and translates them into SDK options. In the warmup, then, you move between stages by editing `TOOL_CATEGORIES` and `SUBAGENTS`.